**Allowed egress hosts left at Not set on a managed Claude Desktop device**

**Allowed egress hosts** is a setting in Claude Desktop's in-app configuration window that lists the hosts shell commands in Code sessions can reach. Leaving it at **Not set** has a consequence when an MDM profile or policy is on the device and that profile leaves the local configuration in place, as one with only app-behavior keys does. In that case Claude Code's sandbox turns on in Code sessions where it can run, and shell commands reach no host.